**SSH remote Code sessions and proxies**

An SSH remote Code session in Claude Desktop on 3P has an agent, the Claude Code engine, that takes no proxy from the user's device. It doesn't use the pinned key (`egressProxyUrl` or `egressProxyPacUrl`), the device's OS proxy settings, or proxy variables from Claude Code managed settings on the device. The remote host's own network route applies, together with any Claude Code managed settings on that host.